On her first day with a new legal tool, a solo attorney pastes in a client's invention description. The tool stops before reviewing anything and sends her to a setup step.

That is how the `invention-intake` skill in Anthropic's ip-legal plugin (anthropics/claude-for-legal) is written. Its first step is to read the practice profile, a file describing the user's practice, at `~/.claude/plugins/config/claude-for-legal/ip-legal/CLAUDE.md`. If the file contains `[PLACEHOLDER]`, the skill stops and directs the user to the interview that writes the profile:

```
/ip-legal:cold-start-interview
```

The profile matters because it records items such as patent filing strategy and technology areas of interest, which shape the screen. A second check follows. If the profile shows a trademark-only or copyright-only practice with no patent practice, the skill says it is the wrong tool and routes the user elsewhere.